Compared with Compliance API transcripts for Claude Enterprise, OpenTelemetry logging for Cowork and Claude Code holds less of each session's content. User prompts and assistant responses are included subject to content-capture settings. Tool inputs arrive as truncated summaries, tool results as metadata such as size and success, and files as paths. Claude Code can go further, capturing tool result content and file contents through optional settings that are capped in size.